`/claude-api latency-optimize` decides whether it may edit a Claude API project from the kind of request it receives. "Make it faster", "find what you can" or an idea to try is already a yes, so this claude-api skill workflow edits the working tree without asking again. Those edits stay uncommitted and are made one at a time, or each as its own patch, so any one can be reverted alone. A bare subcommand, a question, a request for links or "change nothing" grants no such permission. The diff is then described and offered.